String comparisons in a Terraform configuration deserve a review before upgrading. Where a value has turned from a string into an object, comparing it with a string raises no error, yet resources can be created, changed, or destroyed as a result. Assigning a string to such a value behaves differently and halts `terraform plan`. Both effects trace to the Anthropic Terraform provider, whose latest release as of December 15, 2026 made some arguments and attributes objects; its changelog lists them all.